**Q: The issuer, audience and subject all line up, yet one host keeps failing Anthropic's federated token exchange. Could timing matter?**

Yes, check the time claims and that host's clock. Workload Identity Federation, which trades your identity provider's JWT for a short-lived Claude API token, requires `exp` to be in the future and `nbf` and `iat` to be in the past. These checks allow a 30-second skew window. If the workload host's clock has drifted, Anthropic rejects a token that is valid in every other respect. Decode the JWT and compare the three values with the real current time. For an `exp` in the past, confirm that your identity provider is projecting a fresh token and that the SDK is rereading the token file.